A contractor is weighing an offer on a boarded-up rowhouse in Baltimore and wants to know what comes with the land before signing. Site Feasibility, a feature of Maryland Community Compass, handles this parcel by parcel. The platform, which the State of Maryland offers free and which can be added to Claude, evaluates a parcel across hundreds of federal, state, and local datasets. They include property records, environmental cleanup sites, historic register listings, conservation easements, green infrastructure, and Baltimore City Vacant Building Notices. They also include overlays for Maryland place-based programs, meaning programs tied to a location, such as Opportunity Zone, Enterprise Zone, and Sustainable Community, among others. For the rowhouse, the contractor can ask Claude about a vacancy notice, a historic listing, and program overlays for that address.